Once setup of an MCP tunnel stack in Claude Enterprise passes, one credential has finished its job but may still be valid. Anyone who has it can change which certificate authorities (CAs) the tunnel lists, by adding one or revoking one, for as long as it is neither revoked nor expired. This credential is the setup token. Because the install runs without it, it should be revoked right after a successful setup.